# Naming conventions in the Anthropic SDKs: clients, methods and models

Each Anthropic SDK spells the Messages API request in the idiom of its language. Learning how the names differ makes it easier to read Claude API code in a language you rarely use.

| | Python | TypeScript | C# | Go |
|---|---|---|---|---|
| Client | `anthropic.Anthropic()` | `new Anthropic()` | `new AnthropicClient()` | `anthropic.NewClient()` |
| Method | `client.messages.create` | `client.messages.create` | `client.Messages.Create` | `client.Messages.New` |
| Model | `"claude-opus-5-6"` | `"claude-opus-5-6"` | `Model.ClaudeOpus5_6` | `anthropic.ModelClaudeOpus5_6` |
| Token setting | `max_tokens=1000` | `max_tokens: 1000` | `MaxTokens = 1000` | `MaxTokens: 1000` |

**Imports.** Python begins with `import anthropic`, and TypeScript with `import Anthropic from "@anthropic-ai/sdk"`. C# brings in the namespaces `Anthropic` and `Anthropic.Models.Messages`. Go imports `github.com/anthropics/anthropic-sdk-go/v2`.

**Parameters.** Python passes keyword arguments, while TypeScript passes one object literal. C# fills a `MessageCreateParams` object. Go fills `anthropic.MessageNewParams` and passes `context.Background()` ahead of it.

**The user turn.** The same message is expressed four ways:

```python
messages=[{"role": "user", "content": "Define photosynthesis."}]
```

```typescript
messages: [{ role: "user", content: "Define photosynthesis." }]
```

```csharp
Messages = [new UserMessageParam { Content = "Define photosynthesis." }]
```

```go
Messages: []anthropic.MessageParam{
	anthropic.NewUserMessage(anthropic.NewTextBlock("Define photosynthesis.")),
},
```

Python and TypeScript state the role as a field. In C# and Go, the name of the type or helper function carries it.

**The result.** TypeScript and C# put `await` in front of the call. The Python quickstart, saved as `quickstart.py` and launched with `python quickstart.py`, assigns the message directly. Go returns a message together with an error, and the error should be checked before the message is used.